**Before choosing self-hosted sandboxes for Claude agents on Google Cloud**

Hosting an agent's sandbox yourself calls for one check first: the "Features not supported" list has entries on workers and memory stores that bear on this setup. Self-hosted sandboxes are a beta feature of Claude Managed Agents on Claude Models on Google Cloud (Anthropic managed), where Anthropic operates the Claude API. Cloud sandboxes are the other sandbox type, also beta. Sessions are available too, together with beta vaults, session budgets, scheduled deployments, permission policies, outcomes, memory stores, GitHub access, event deltas, async tools, agent configurations, and multiagent orchestration (session threads and dynamic workflows).